A logistics firm wants live video between its dispatchers and warehouse supervisors, built into a Windows tool of its own design. Demir, the engineering lead, has a staffing worry: his developers write C# every day, and only one of them is comfortable in C++.

According to the `video-sdk/windows` skill in the partner-built Zoom plugin for Claude, the Zoom Video SDK for Windows lets developers build custom video applications with either C++ or C#/.NET integration. Demir's team can therefore stay in .NET.

The skill shows how each route works. A native C++ program built on Win32 uses the SDK directly. A C# program built on WinForms or WPF reaches the SDK through a C++/CLI wrapper, a layer that connects a native C++ library to .NET code. Demir can give the wrapper to his C++ developer and the application itself to everyone else.